`pluginver_` is the prefix of plugin version IDs in the Claude Enterprise Plugins API, and it decides which error a bad `{version}` path value produces. Without the prefix, the request gets `400`. The literal `latest` is the one exception, and only on endpoints that accept it: `GET /v1/organizations/plugins/{plugin_id}/versions/{version}` does, and the download endpoint ending in `/content` does not. With the prefix present, a value that identifies no version of the plugin named in the path gets `404`.